**Claude Enterprise admin, about to validate a migration. Should our saved `usage_report/messages` totals match the new usage endpoint exactly?**

Don't make equality the pass condition. `/v1/organizations/usage_report/messages`, part of the legacy Usage and Cost API, leaves out usage from some Claude products, for instance Cowork, text chats in Claude, and Claude Code in the terminal. The beta Usage and Cost Analytics API counts that usage in `/v1/organizations/analytics/usage`, so for the same dates its totals can come out higher than your saved numbers.

Going back isn't an option either: that legacy endpoint and `/v1/organizations/cost_report` are not available to Claude Enterprise organizations.